**Context defaults in computer-use-best-practices**

The computer-use-best-practices quickstart in Anthropic's claude-quickstarts repository ships with these context defaults:

```
image_prune_min=3
image_prune_interval=40
autocompaction_trigger_tokens=150_000
```

They are tuned so that screenshot-heavy runs prune old images before ever reaching the trigger for server-side summarization, while screenshot-light runs do neither. For a consistently short workload, the README recommends `image_prune_strategy="none"`, with summarization as a rare safety net. For a consistently long and visual workload, it recommends lowering `image_prune_interval` and keeping summarization for the text that pruning cannot remove.